Should Claude ask for the current screen after each batch of desktop actions, or should the application simply send it? The computer use toolset on the Claude API (`computer_toolset_20260801`) allows either. An application that prefers not to wait captures the display itself and places the picture in an extra `image` block on the batch's final `tool_result`. A developer who wants the request to come from Claude uses prompting instead, instructing it to finish each batch action with the `screenshot` member tool.